Users of a recipe assistant often wander off to chop vegetables and return ten minutes later. Their next question fails with a 404, and the developer is about to write recovery code.

The assistant uses message threads, a beta Claude Messages API feature in which the server keeps the conversation. A thread expires 5 minutes after its last request, and continuing it then returns `thread_not_found`. Recovery means a replay: sending the full conversation again in a new create request.

The SDK thread helper does this on its own. It holds the full conversation in memory and replays it once when the API returns `thread_not_found`, `thread_already_continued` or `thread_continue_in_flight`. In TypeScript (`@anthropic-ai/sdk` 1.2.0 or later), the assistant creates the helper with `client.beta.messages.thread({...})` and sends turns with `await thread.send(...)`, and the cook's late question triggers the replay.